The prefix checks of preserved thinking look at edits made to earlier turns in a Claude API conversation. What a failed check does is described model by model, so a result seen on one model should not be taken as the rule for another. At `https://platform.claude.com/docs/en/build-with-claude/preserved-thinking/prefix-checks.md`, Claude Platform lists which edits are checked, which models run the checks, and how to handle both outcomes.